**Questions and Answers: Automation in Anthropic's Zero Trust Guide for AI Agents**

*Where does the guide want policy enforcement to end up?*
Anthropic's "Zero Trust for AI agents" says documented policies and incident response procedures supply a baseline. As governance matures, the goal is to shift enforcement from periodic reviews to automated checks built directly into deployment pipelines.

*What does that look like at the highest tier?*
The Advanced tier, the top of the guide's three, names it continuous policy enforcement with automated compliance checking. Policy checks run in deployment pipelines, violations are detected automatically, metrics track policy compliance and effectiveness, governance decisions leave audit trails, and policies are updated from incident learnings.

*Is recovery automated at that tier too?*
Yes. Advanced recovery means self-healing systems with automatic remediation: automatic restart when an agent fails, circuit breakers that isolate failing components, and automatic provisioning of replacement agents when recovery fails.

*Does self-healing make basic rollback unnecessary?*
No. The guide says the fundamentals still matter, and that no amount of automation will help an organization that cannot reliably return to a known-good state.

*Should infrastructure updates wait for manual approval?*
The guide recommends turning on automatic updates for any component where the risk of an automated update causing an outage is acceptable. It argues that manual approval steps introduce delay and that delay is now the primary risk.

*Does automatic updating conflict with signature checks?*
According to the guide, "auto-update on" and "verify signatures before deployment" complement each other. Signed updates from a trusted supplier should pass through automatically, and unsigned changes should be rejected outright.